`/ai-governance-legal:customize`, a skill in Anthropic's claude-for-legal AI Governance plugin, tells Claude to begin by reading two files: the plugin config and the shared company profile one level up.

```
~/.claude/plugins/config/claude-for-legal/ai-governance-legal/CLAUDE.md
~/.claude/plugins/config/claude-for-legal/company-profile.md
```

If the plugin config does not exist, or still contains `[PLACEHOLDER]` values, Claude is to tell the user to run `/ai-governance-legal:cold-start-interview` first, since customize only adjusts a profile that already exists.